**What is the CLAUDE.md file in the cwc-long-running-agents repo for?**

The file `claude-code-config/.claude/CLAUDE.md` in Anthropic's GitHub repository anthropics/cwc-long-running-agents is an example project file titled "Long-running conventions for this project". It sets conventions for a Claude Code agent whose work spans many sessions. The config's README sums them up as three ideas: a progress-file convention (a handoff note called `PROGRESS.md`), one feature at a time, and proof before passing, meaning a test is not marked as passing until evidence has been opened. The file is licensed Apache-2.0 and carries the notice "Copyright 2026 Anthropic PBC". It ships inside a `.claude/` folder that is meant to be copied into a project as a starting point and adapted.